**Q: New here. I have an older copy of the Claude Agent SDK for TypeScript pinned in my project. Can I simply switch the model to Opus 4.7 and leave the SDK version alone?**

Not if your pinned version is earlier than 0.2.111. Opus 4.7 became available with version 0.2.111 of the Claude Agent SDK for TypeScript, and the release note stated that this version of the SDK was required to use the model. Changing the model alone isn't enough on an earlier release, so update the package first.

Check one thing while upgrading: 0.2.111 also changed `options.env` to overlay the inherited `process.env`, and 0.2.113 reverted it to replacing `process.env`. The behavior you get depends on which version you land on.